**/setup-cowork**

`/setup-cowork` is a skill in Claude Cowork that helps a user find a fitting plugin. To run it, type this in a new Cowork conversation:

```
/setup-cowork
```

The skill starts a short interview in which Claude asks about the type of work the user does. Claude then suggests the plugin that would work best for those needs. The user can add it right from chat and test it in the same conversation.